Suppose an agent creates two memory files, edits a third, and deletes a fourth, and then its self-hosted worker is canceled mid-session. In Claude Managed Agents (beta), the new and edited files reach the memory store, and the store directories are removed from the host. The fourth file survives in the store unless a previous sync removed it. The session itself is shut down before the worker exits, as with a session stop. All of this is the canceled worker's teardown, which uploads changes but transmits no deletions.